Hookify rule files belong in the project's `.claude/` directory, meaning the `.claude/` folder inside the current working directory where Claude Code was started. They must not be created in the plugin's own `.claude/` directory. The `/hookify` command file of Anthropic's hookify plugin has Claude write each rule to a path relative to the working directory, creating the folder first if it is missing:

```
mkdir -p .claude
.claude/hookify.{name}.local.md
```